The `runc` option in self-hosted Claude Managed Agents runs sandboxes as ordinary containers on Kubernetes. `runc` is the standard container runtime, and the option exists for nodes that can run neither gVisor nor Kata, the two sandboxed runtimes. It carries a serious risk. Agents' commands use the same kernel as the node, so a kernel flaw can hand an agent control of that node along with every pod running on it.